A logistics company has a Claude agent build a route spreadsheet each morning, and dispatchers want it emailed to them. The Go developer can already see the spreadsheet among the run's files but still needs its actual bytes.

For a Claude Managed Agents session, the Anthropic Go SDK fetches file content with `client.Files.Download`. The namespace differs from the listing step: session files are listed through `client.Beta.Files`, while the download is on `client.Files`. Given `f`, a listed file whose `Downloadable` field is true:

```go
resp, err := client.Files.Download(ctx, f.ID, anthropic.FileDownloadParams{})
if err != nil {
    panic(err)
}
data, err := io.ReadAll(resp.Body)
resp.Body.Close()
if err != nil {
    panic(err)
}
```

The call takes the file ID and an empty `anthropic.FileDownloadParams{}`. `io.ReadAll(resp.Body)` reads the content into `data`, and `resp.Body.Close()` closes the body afterwards, leaving the bytes ready to attach to the email.